**Q: How many tools does the Managed Agents TypeScript MCP server expose, and are they all plain API wrappers?**

Nine, and all but one are direct wrappers. In the `managed-agents/mcp-server-typescript` quickstart of anthropics/claude-quickstarts, eight tools map 1:1 to Claude Managed Agents endpoints. The ninth, `wait_for_idle`, is a shim between SSE (server-sent events, the streaming form in which a session's events arrive) and the request/response pattern of a tool call. The server offers two transports, stdio and HTTP, and the same handlers serve both: the nine tool registrations sit in one shared file, `src/tools.ts`, and the Anthropic SDK calls in the shared `src/managed-agents.ts`.